**The workspace trust dialog in your home directory**

The workspace trust dialog is where you tell Claude Code that you trust a folder, and Claude Code ordinarily keys and stores that acceptance according to where you started it. Your home directory is an exception. If you accept the dialog in the home directory itself, Claude Code doesn't save the trust.